Rafael leads a small team and wants Claude Code to stay within the git worktrees under `.claude/worktrees/`. Months ago he added one rule that blocked leaving a worktree. After an update, a teammate working in the terminal finds that the rule no longer holds Claude within that folder, while another teammate on Claude Desktop sees no change.

His rule denies `ExitWorktree`. Claude Code 2.1.361 (January 6, 2027) changed a deny rule on `ExitWorktree` alone so that it no longer keeps Claude within `.claude/worktrees/`, except in Claude Desktop. That exception explains why the two teammates see different results.

For the terminal user, Rafael needs a second deny rule. With both `ExitWorktree` and `EnterWorktree` denied, Claude is kept within `.claude/worktrees/`.